**The eight built-in tools, by name**

`bash`, `write`, `edit`, `read`, `glob`, `grep`, `web_fetch` and `web_search` make up the agent toolset in Claude Managed Agents (beta). They fall into four groups:

- `bash` runs any command, and that includes requests to allowed hosts.
- `write` and `edit` change files in the sandbox.
- `read`, `glob` and `grep` read files in the sandbox.
- `web_fetch` and `web_search` return pages and search results from the web, through Anthropic's servers.

All eight are enabled by default when an agent uses the toolset.